The `retrieve` method on `client.beta.organization.external_storage` in the Anthropic Python SDK makes an Admin API request for one customer-owned Amazon S3 bucket used with Enterprise Frontier Safeguards (beta). It takes the bucket's ID, and the result's `status.type` holds the status. The request uses the same credentials as setting up customer-owned storage.

```python
import anthropic

client = anthropic.Anthropic()

storage = client.beta.organization.external_storage.retrieve(
    "estrg_01SDCCSbTxrXDpWc1phhtcfK"
)

print(f"status: {storage.status.type}")
```